Custom tools connect a Claude Agent SDK application to processes specific to its setting. They are the way to integrate external approval systems, meaning existing ticketing, workflow or approval platforms. They also serve to implement domain-specific interactions tailored to the application's needs, with code review interfaces and deployment checklists as examples.